Claude Opus 5.6 (`claude-opus-5-6`) and Claude Sonnet 5.6 (`claude-sonnet-5-6`) share the same platform availability. Both models are offered on:

- the Claude API
- Amazon Bedrock (`bedrock-runtime`)
- Claude Platform on AWS
- Claude Models on Google Cloud (Anthropic managed)
- Claude Models on Google Cloud (Google managed)
- Claude in Microsoft Foundry